The Zoom Commerce API is served from the base URL `https://api.zoom.us/v2`, according to the Commerce reference in the partner-built Zoom plugin (anthropics/knowledge-work-plugins). Every endpoint path the reference lists begins with `/commerce/`, as in `/commerce/orders` or `/commerce/quotes`. A full request URL joins the base URL and the path:

```
GET https://api.zoom.us/v2/commerce/orders
```